**Q: What's in a prompt eval report besides the average score?**

Most evaluation frameworks generate detailed reports showing how each test case performed. Claude Academy's course Claude with Google Cloud's Vertex AI lists three things these reports typically include:

- **Individual test case results**, which let you see exactly what the model produced.
- **A scoring breakdown**, which helps you understand why certain outputs scored poorly.
- **Reasoning**, which gives feedback on what is missing or incorrect.

The report for the course's meal-planning prompt, for example, shows 50 test cases with an average score and a pass rate, then a row per case. That case-level detail is what you use to work out where your Claude prompt needs improvement.